# Code review: JWT verification in a Python MCP server

The change under review adds OAuth token checks to a Model Context Protocol (MCP) server built on the MCP Python SDK and PyJWT. These are the lines in question:

```python
# in verify_token
try:
    signing_key = self.jwks_client.get_signing_key_from_jwt(token)
    claims = jwt.decode(token, signing_key, algorithms=["RS256"], issuer=ISSUER)
except jwt.PyJWTError:
    return None

# in the auth settings
"issuer_url": AnyHttpUrl(ISSUER),
"validate_token_resource": True,
```

**Blocking call in an async method.** `self.jwks_client` is a `jwt.PyJWKClient`, which blocks while it fetches keys. Move the call off the event loop:

```python
signing_key = await asyncio.to_thread(
    self.jwks_client.get_signing_key_from_jwt, token
)
```

**Missing audience.** `validate_token_resource` doesn't look at the token. Its effect is that the SDK refuses a token whose `AccessToken.resource` isn't `resource_server_url`. The token's own audience is checked by `jwt.decode`, so add `audience=MCP_SERVER_URL`, the URL that clients connect to. Also require `mcp>=2.2`, because earlier SDK versions ignore `validate_token_resource`.

**Outages treated as bad tokens.** When the JWKS endpoint, which publishes the signing keys, can't be reached, that is an outage and says nothing about the token. Re-raise that error first, and return `None`, which sends the client a `401` challenge, only for the other PyJWT errors:

```python
except jwt.PyJWKClientConnectionError:
    raise
except jwt.PyJWTError:
    return None
```

**Altered issuer.** `AnyHttpUrl(ISSUER)` adds a trailing slash, and the issuer is compared character by character. Pass the plain string through `model_validate`, which leaves it as it is:

```python
auth=AuthSettings.model_validate(
    {
        "issuer_url": ISSUER,
        "resource_server_url": MCP_SERVER_URL,
        "required_scopes": ["mcp:tools"],
        "validate_token_resource": True,
    }
),
```